A platform team lead already watches her engineers' coding-assistant activity in one monitoring dashboard, and she would rather not open a second one for the custom agents her group is now building. She does not have to. According to Anthropic's October 14, 2026 announcement of agent observability on the Claude Platform, teams that already send Claude Code or Cowork traces to an observability tool can have the agents they build on the Claude Platform show up in the same place. Those agents send OpenTelemetry (OTel) traces, which are step-by-step records of agent activity, from Claude Managed Agents, the Messages API, or Anthropic SDKs. Her Managed Agents or Messages API traffic needs a destination set in the Claude Console; SDK traces export automatically. The feature launched in public beta.